**Q: I'm new to this and about to put a Claude prompt into a serious application. How should I test it?**

Use systematic evaluation. That means running the prompt through an evaluation pipeline, which is automated testing that scores it, instead of trying it by hand once or a few times. The pipeline gives you objective scores showing how well the prompt performs across a wide range of scenarios. With that data you can iterate on the prompt confidently and catch issues before they reach production. Expect more work and cost upfront than with quick manual checks.